`workspace:developer` and `workspace:inference` are the only `oauth_scope` values that OAuth-authenticated callers of the Claude Admin API can work with when creating or modifying a Workload Identity Federation (WIF) federation rule, the resource binding an issuer to a service account. Any other scope falls outside what the API allows these callers to do. A rule with `org:admin` or `workspace:manage_tunnels`, for instance, has to be created or changed in the Claude Console.